**Why long agent runs matter for legal work at Thomson Reuters**

Thomson Reuters builds AI for legal, tax, accounting, compliance, and other high-stakes professional workflows. Anthropic's article of July 8, 2026 reported that the company had set out to teach an agent to use all the tools it once offered as standalone software, and that a single agent now had simultaneous access to hundreds of company tools. CoCounsel Legal, the company's legal AI platform, used to run separate skills one after another. Rebuilt on the Claude Agent SDK, it plans, delegates, and orchestrates across tools and content sources in real time.

One of the four things that CTO Joel Hron's team requires of a model is steadiness across long chains of tool calls, so that an agent finishes real work instead of stalling halfway through. The team's hopes for newer models followed the same line. According to the article, Hron and his colleagues were eager to push Claude Fable 5 and future Claude models on three fronts: work over longer horizons, improved context management, and tool calling they can count on across the chain of tasks an agent runs.

Those three, the article said, are the directions that models like Claude Fable 5 are being built around. For work that ultimately has to hold up in court, Hron regarded this as the next frontier worth pushing on. The article closed its case with a standard for the field: professional AI "has to work in environments where being almost right is not good enough."